`claude_artifact_commented` is the Claude Compliance API activity type for comment activity on a published artifact. It covers three actions: adding a comment, changing a thread's resolved state, and deleting a thread. The actor is the user who performed the action. The comment text is stored with the artifact and is not part of the record that GET `/v1/compliance/activities` returns. A separate type, `claude_artifact_comments_viewed`, records that an artifact's comments were viewed.